**Working out tool prefixes in the Agent SDK workshop**

To know how MCP tools are named in any part of anthropics/agent-sdk-workshop, the Python workshop for the Claude Agent SDK, find the server key, meaning the dict key passed in `mcp_servers={...}`. For a breakout it equals the category name, so the support category yields tools beginning `mcp__support__`. For the guided demo, look at `build_options()` inside `agent.py`: the tools there match `mcp__research__*` because the key is `"research"`.